# Migration notes: taking a memory-enabled agent from cloud to self-hosted

An agent that uses memory stores on a Claude Managed Agents cloud environment can use them on a self-hosted one. A memory store is a set of memories the agent handles as files. The main difference is that your worker, not Anthropic's infrastructure, downloads each store into the sandbox and syncs it back.

**What carries over.** Stores are still listed in `resources` (C# and Go: `Resources`) at session creation, up to 8 for each session. They appear in the same directories under `/mnt/memory/`.

**What the requests need.** The feature is reached on the Claude API through the Managed Agents API, and requests require the beta header `managed-agents-2026-04-01`. Switching models won't remove the beta label, because memory stores in self-hosted sandboxes are in beta on every model.

**What your host must leave alone.** Provide a writable `/mnt/memory`, but don't create the store directories under it. The worker makes them when it claims a session, and any existing item at a store's path makes it fail the work item. A read-only volume mounted at that path counts, since mounting puts a directory there.

**What to check in the tool list.** For a store attached with `access: "read_only"`, the self-hosted `write` and `edit` tools decline to change files in its directory. The `bash` tool isn't stopped from changing them on local disk, although those changes never reach the store.

**Which worker to run.** Use `ant` CLI 1.33.0 or later, or `EnvironmentWorker` from the Python, TypeScript or Go SDK, on a POSIX filesystem. Windows hosts aren't supported.